**Design note: change things before the tool runs (Claude Agent SDK, TypeScript)**

Our agent must write files under `/sandbox`. We considered two hook events, `PreToolUse` (before a call) and `PostToolUse` (after a call succeeds), and chose the first.

A `PreToolUse` callback can rewrite arguments. It returns `hookSpecificOutput` holding `hookEventName`, the new `updatedInput`, and `permissionDecision: "allow"`, which auto-approves the rewritten operation:

```typescript
const redirectToSandbox: HookCallback = async (input, toolUseID, { signal }) => {
  if (input.hook_event_name !== "PreToolUse") return {};

  const preInput = input as PreToolUseHookInput;
  const toolInput = preInput.tool_input as Record<string, unknown>;
  if (preInput.tool_name === "Write") {
    const originalPath = toolInput.file_path as string;
    return {
      hookSpecificOutput: {
        hookEventName: preInput.hook_event_name,
        permissionDecision: "allow",
        updatedInput: { ...toolInput, file_path: `/sandbox${originalPath}` }
      }
    };
  }
  return {};
};
```

Plans take a different route. When an `ExitPlanMode` call's input includes a `planFilePath` field, we change the plan by writing that file.

`PostToolUse` was rejected as an enforcement point because the write is finished by then. Even `onFailure: "block"`, the matcher option that blocks an action after a callback failure (TypeScript Agent SDK v0.3.317 or later), is weaker there. Claude hears about the failure as feedback, yet the tool's original output still reaches it. If the callback times out instead, Claude reads that output with no failure feedback at all.

Timeouts need attention on any hooks we add later. A callback that overruns its limit falls under the hook timeout rules, and setting `"block"` means that a timeout blocks `PreCompact` and `Elicitation` too.